**Millentic and its Claude connector**

Millentic is a service that links a company's business systems to a data warehouse belonging to that company. The systems it connects include webshops, ERPs (enterprise resource planning systems) and CRMs (customer relationship management systems). A connector for Millentic is listed in the Claude marketplace, and its job is to bring the data held in that warehouse into Claude.